**`prefix_mismatch_behavior` across SDK languages**

| Language | Name |
| --- | --- |
| Java, PHP | `prefixMismatchBehavior` |
| C#, Go | `PrefixMismatchBehavior` |

These are the SDK names for the Claude API's `prefix_mismatch_behavior` setting, added by the beta header `thinking-binding-controls-2026-08-01`. It chooses what happens when a resent thinking block fails the prefix check, for example because `system`, `tools`, or an earlier message changed after Claude produced it. With no value chosen, the model that receives the request determines the result. Claude Opus 5.6 returns a 400 error, for example, while Claude Opus 5.5 might or might not.